**`anthropicFamilyTier` in Claude Desktop**

`anthropicFamilyTier` is set on an entry of `inferenceModels`, the list of models for a third-party deployment of Claude Desktop. As of v19.39161.7 (2026-12-21), it was how administrators chose which model the name `opus` or `sonnet` refers to. That release had moved those names to Opus 5.6 and Sonnet 5.6 with all providers and most gateways. Where `inferenceModels` held only older versions, the move had no effect.